**Delist requested**

**Delist requested** is the label shown in the page header menu of a plugin's page in the developer portal at claude.ai/directory/manage. It means the developer selected **Delist plugin** for a plugin that is live in Anthropic's directory and the request to stop listing it is still pending. Delisting can take time to reach every Claude app.